**I only inspect `stop_reason` on Claude turns that contain a tool call. Does that cover `schema_enforcement_failed`?**

No, check for it on every turn. A `stop_reason` of `schema_enforcement_failed` means the turn's output never matched the schema, and it should become an error whether or not a `tool_use` block is present. In a streaming beta tool runner in the TypeScript SDK (`client.beta.messages.toolRunner` with `stream: true`), the comparison uses a cast to `string`:

```typescript
class TruncatedToolInput extends Error {}

// inside the outer loop over the runner
const message = await messageStream.finalMessage();
if ((message.stop_reason as string) === "schema_enforcement_failed") {
  throw new TruncatedToolInput("output never matched the schema");
}
```

This error is not retried, so the surrounding `catch` must rethrow anything that is an instance of your application-defined `TruncatedToolInput`. On `@anthropic-ai/sdk` releases before 0.121.0, skipping the check lets the runner execute that turn's tools.